Fundamentals, balance sheets, income statements, cash flow statements, analyst reporting and events for an instrument are each named in a tool of one Claude marketplace plugin. The tools are `get_instrument_fundamentals`, `get_instrument_balance_sheets`, `get_instrument_income_statements`, `get_instrument_cash_flow_statements`, `get_instrument_analyst_reporting`, `get_instrument_events` and `get_all_instrument_events`, and they come from the Clear Street plugin.